Dozens of calls in a bike-rental platform's codebase tell Claude what shape its answers should take, some with a class and some with a dictionary. Hearing that the `anthropic` Python SDK 1.x breaks this argument, the developer cannot tell which lines need editing.

The value passed to `output_format` decides it. A type, meaning a Pydantic model or class, keeps working on the `parse()`, `stream()` and `tool_runner()` helpers and on the non-beta `messages.count_tokens()`. It is the one form those helpers still take. A dict literal such as `{"type": "json_schema", ...}` must move to `output_config`.

```python
# Class name (Booking is a Pydantic model): leave unchanged
client.messages.parse(..., output_format=Booking)

# Dict literal in 0.x: migrate
client.beta.messages.create(..., output_format={"type": "json_schema", "schema": Booking.model_json_schema()})

# 1.x form
client.beta.messages.create(..., output_config={"format": {"type": "json_schema", "schema": Booking.model_json_schema()}})
```

Note that `beta.messages.count_tokens()` has no `output_format` parameter in 1.x, in either form.